# Do and don't: handling live previews from Claude Managed Agents

Event deltas (beta) let a Claude Managed Agents stream preview agent output through `event_start` and `event_delta` events, ahead of the buffered event that serves as the record.

**Do** quote the stream URL in a shell, where `[]` is a glob pattern. Percent-encoding the brackets also works, as in `GET /v1/sessions/{session_id}/events/stream?event_deltas%5B%5D=agent.message`.

**Don't** look for a subagent's live text on the session-level stream. It is sent on the subagent's own thread stream, `GET /v1/sessions/{session_id}/threads/{thread_id}/stream`, which accepts `event_deltas[]` too.

**Do** match on the delta type `content_delta`. The name `content_block_delta` belongs to Messages API streaming, and the two wire formats differ by design. A previewed `agent.message` has one `event_start` and then only `event_delta` events, with no start or stop for each content block and no stop event for the message.

**Don't** build a pane for streamed reasoning on top of `agent.thinking` previews. That opt-in produces an `event_start` when a thinking block begins and no deltas at all. The buffered `agent.thinking` event that follows reports progress and holds no thinking content, so a "thinking" indicator is what it supports.

**Don't** require `id` or `processed_at` on every event you parse. Persisted events have them, but the two preview events do not, and the only identifier they hold is that of the event they preview. A router that splits types on the dot of `{domain}.{action}` also needs a special case, because `event_start` and `event_delta` do not follow that convention.

**Do** let consumers that need no live display ignore both preview events. They still read a complete, correct stream from the buffered events.